By default, the Message Batches API drops invalidated thinking blocks for Claude Fable 5.2 while the Messages API rejects the request. To get dropping on the Messages API as well, send the beta header `thinking-binding-controls-2026-08-01` and give `thinking.block_binding.prefix_mismatch_behavior` the value `"drop_block"`. Check output token counts on real workloads before depending on it. Anthropic observed extra thinking and higher output token use when prior thinking was lost every turn. That scenario is the worst case, and the actual increase depends on how often a harness changes earlier turns.